**An HTTP 400 while downloading Claude API batch results**

When a request for a Message Batch's `.jsonl` results on the Claude API comes back with status 400, the status alone cannot separate the endpoint's listed error codes, because all three share it. The response body's `error.details.error_code` field tells them apart: `organization_on_hold`, `cmek_key_disabled` or `claude_code_key_creator_not_member`. These are the codes listed for Retrieve Message Batch results (`GET /v1/messages/batches/{message_batch_id}/results`). General HTTP errors remain possible there too, as on any method.